**Q: Where do I see whether people in my org actually use Claude Science?**

Two places report Claude Science adoption and usage. The first is Analytics, which you open from the user menu and which has a Claude Science tab with adoption and session metrics. The second is the Claude Enterprise Admin API, which returns Claude Science usage alongside the usage of your other products.

Check your plan before building anything on the API, because the Claude Enterprise Admin API is available on Enterprise plans only. On Enterprise, it gives per-member Claude Science figures that you can retrieve programmatically, while Analytics is where you view the metrics directly.